**Preparing an environment without talking to Claude**

Tomás builds container images for his team and wants a step that runs Claude Code's preparation scripts and then stops. His workaround was to send a throwaway prompt such as "say ok" just to make Claude Code start and finish.

The `--init-only` flag removes the need for that:

```bash
claude --init-only
```

With this flag, Claude Code runs two groups of hooks, which are user-defined handlers that execute automatically at lifecycle events. It runs `Setup` hooks, and it runs `SessionStart` hooks that have the `startup` matcher. It then exits, and no conversation begins.

Tomás should remember that both groups execute. Any `SessionStart` hook matching `startup` will run during his image build alongside the `Setup` hooks. A successful run prints nothing to the terminal.